Web search reaches external entities, while a memory tool works within a closed domain. The TypeScript Agent SDK lets a custom MCP tool defined with `tool()` state which kind it is through one annotation. Left unset, the value is `true` and the tool is described as dealing with external entities, so a closed-domain tool has to set `false`. The annotation, a hint and not a basis for security decisions, is `openWorldHint`.

```typescript
// extras argument of tool() for a closed-domain tool
{ annotations: { openWorldHint: false } }
```